**`df -h` and `df -i` for Claude Code disk errors**

On macOS and Linux, two shell commands diagnose a Claude Code disk-full error. `df -h <dir>` reveals which volume holds the directory and how full it is, while `df -i <dir>` reports how many inodes are free; every file takes one inode. Replace `<dir>` with the temporary directory that Claude Code's message names:

```bash
df -h /tmp/claude-501
df -i /tmp/claude-501
```